An onboarding wiki for a golf-course tee-time app has a draft sentence: "Since we reach Claude through Google, Google handles our prompts and everything stays on its cloud." A new hire is asked to verify it.

The app uses Claude Models on Google Cloud (Anthropic managed), and for this offering both halves need correcting. Google Cloud handles access and billing, while Anthropic runs the API and is the data processor. Processing isn't confined to Google Cloud either: some supporting services, Anthropic's trust and safety systems among them, process data outside it.

For how long data is kept, the wiki can refer to the Claude API's data retention policy. The Anthropic managed offering follows that same policy, including its model-specific requirements, so the new hire adds a note to check the requirements for whichever model the app calls.